**Q: I already registered an OAuth app for our MCP server, but its redirect goes to `localhost`, not `127.0.0.1`. Can Claude Desktop use it anyway, or do I start over?**

You can keep it. In an MDM or bootstrap configuration, put your client's ID in `oauth.clientId` on the server's `managedMcpServers` entry. That key makes Claude Desktop use your client rather than registering its own.

By default, the app receives a managed MCP server's sign-in at `http://127.0.0.1:53280/callback`. Two more keys handle a client whose redirect URI differs:

* `oauth.callbackHost`, for a redirect URI that uses `localhost`
* `oauth.callbackPort`, for a redirect URI that uses another port

In your case, set `oauth.clientId` and `oauth.callbackHost`.